**The `"azure"` form of `provider_config`**

`"type": "azure"` tells `external_keys.create` that a customer-managed encryption key (CMEK) is held in Azure Key Vault. Three more fields accompany it: `vault_uri` for the vault URI, `key_name` for the key name, and `tenant_id` for the vault's tenant ID. The Claude Platform Admin API call in the Python SDK looks like this:

```python
client = anthropic.Anthropic()

external_key = client.organization.external_keys.create(
    display_name="<friendly-name>",
    geo="us",
    provider_config={
        "type": "azure",
        "vault_uri": "https://<your-vault-name>.vault.azure.net/",
        "key_name": "<your-key-name>",
        "tenant_id": "<your-tenant-id>",
    },
)
```